`mcp_server_name` links an `mcp_toolset` entry in a Claude Managed Agents agent's `tools` to an MCP (Model Context Protocol) server declared in `mcp_servers`. Its value matches that server's `name`. In the Python SDK's beta `client.beta.agents.create` call, the entry can share the `tools` list with the `agent_toolset_20260401` toolset.

```python
agent = client.beta.agents.create(
    name="MCP Agent",
    model="claude-opus-5-6",
    mcp_servers=[
        {"type": "url", "name": "my-tools", "url": "https://my-mcp-server.example.com/sse"},
    ],
    tools=[
        {
            "type": "agent_toolset_20260401",
            "default_config": {"enabled": True, "permission_policy": {"type": "auto"}},
            "configs": [
                {"name": "web_fetch", "enabled": False},
                {"name": "web_search", "enabled": False},
            ],
        },
        {"type": "mcp_toolset", "mcp_server_name": "my-tools"},
    ],
)
```